**We review a few vendors every month, and I'm tired of re-explaining our setup to Claude each time. Is there a way to make it stick?**

Create a project from your working folder. In Claude Cowork, the working folder for a vendor risk review is the folder on your computer that holds the vendor's documents and your risk framework, which you give Claude access to in the Claude desktop app. Turning that folder into a project keeps three things attached: your risk framework, your instructions and memory. This step is meant for teams like yours that run vendor reviews regularly.